**Briefing: Where the Zoom Apps Skill Sends Developers**

The `zoom-apps-sdk` skill belongs to the Zoom partner-built plugin in anthropics/knowledge-work-plugins. It covers Zoom Apps, which are web apps that run inside the Zoom client, and it includes an index organized by what a developer wants to build. Four of its routes are summarized here.

**Guest or anonymous access.** The skill pairs two documents: `examples/guest-mode.md`, which covers Guest Mode and its three authorization states, and `examples/in-client-oauth.md`, for the `promptAuthorize` flow.

**Virtual camera overlays.** Camera mode rendering is covered in `examples/layers-camera.md`, and the drawing methods are in `references/layers-api.md`. The skill warns that camera mode uses CEF and that CEF initialization takes time. Draw calls issued too early may fail, and the recommended handling is a retry with exponential backoff.

**Serverless deployment.** Developers first read `examples/quick-start.md` to learn the base pattern. After that, the skill refers them to zoomapps-serverless-vuejs, Zoom's sample repository at github.com/zoom/zoomapps-serverless-vuejs, which demonstrates a Firebase pattern.

**Errors.** The first stop is `troubleshooting/common-issues.md`, which holds a quick diagnostic table. By the skill's estimate, three causes account for 90% of Zoom Apps issues. One is the domain allowlist, the list of permitted domains in the Zoom Marketplace. Another is the global variable conflict over `window.zoomSdk`. The third is missing capabilities, meaning those left out of the SDK's `config()` call.